Sending mail from an address such as `hello@yourapp.ample.run`, which belongs to the app itself, is something Claude can do for a hosted app on a paid plan. The tools for email are `ample_email_enable`, `ample_email_disable`, `ample_email_send`, `ample_email_preview`, `ample_email_template`, `ample_email_get` and `ample_email_status`. This paid-plan feature is part of Ample Computer, a plugin in the Claude marketplace.